The troubleshooting guide of the dcf-model skill in anthropics/financial-services attributes #DIV/0! errors in a discounted cash flow (DCF) model to division by zero or to empty cells. Its solution is to add IF statements that handle zeros, in this pattern:

```
=IF([Divisor]=0,0,[Numerator]/[Divisor])
```

The bracketed names are placeholders. The formula returns 0 when the divisor equals zero and otherwise performs the division.